Mei leads engineering at a company that sells appointment-booking software. Customers want their AI applications to reach the booking data, which lives on the company's platform, and she has to decide how those applications connect and prove who they are.

The Streamable HTTP transport of the Model Context Protocol (MCP) is the one that allows communication with remote servers. An MCP client sends each of its messages to the server as an HTTP POST. Server-Sent Events can be added for streaming, but they are optional.

For authentication, the transport works with standard HTTP methods, among them bearer tokens, API keys and custom headers. When tokens are needed, MCP's recommendation is to obtain them with OAuth. Mei's team therefore hosts an MCP server over Streamable HTTP and has clients authenticate with tokens obtained through OAuth. MCP's other transport, stdio, only links local processes on one machine.